How a freedom-to-operate triage memo gets marked depends on who is using it: a lawyer's copy is marked privileged, while a non-lawyer is routed to a separate non-lawyer gate. The memo begins with the work-product header stored under `## Outputs` in `~/.claude/plugins/config/claude-for-legal/ip-legal/CLAUDE.md`, followed by the heading "FTO Triage — First Pass (NOT AN OPINION)". These formatting rules belong to the `fto-triage` skill in the ip-legal plugin of Anthropic's claude-for-legal repository.